**Q: Stream drops or my Node process restarts mid-session. How does a Managed Agents client know which custom tool calls are still pending?**

The reference custom tool loop for Claude Managed Agents (beta, TypeScript SDK) gets each call's state from the session's own events. That loop is the pattern to start from for clients that real users depend on, when calls can need approval or take over 325 seconds.

Because the state comes from the session's events, the client can reconnect after a dropped stream or restart its process. On start, the loop reads the session history. A `user.tool_confirmation` that an earlier run of your process sent can therefore count as the decision for that call. One consequence needs planning: a tool that was running when the process died runs again, so your tools must be safe to repeat.